Trying a stored Managed Agents agent on another model does not require duplicating it or creating a new agent version. The model can be replaced for a single session at creation time, and so can `system`, `tools`, `mcp_servers` and `skills`. Anthropic's road trip planner quickstart (anthropics/claude-quickstarts) does this whenever a user picks a different model, by passing the agent's ID and a `model` value to `client.beta.sessions.create` under the `agent_with_overrides` selector:

```ts
agent: { type: "agent_with_overrides", id: agentId, model: "claude-opus-5" }
```